# Questions and answers: when Claude asks before each browser action in Claude Desktop 3P

**Which sites trigger a question before each action in the built-in browser?**
In Claude Desktop on third-party (3P), two kinds do: sites that Anthropic's site safety check flags for confirmation instead of blocking, and sites on the organization's private network.

**How does an admin remove the questions for a flagged site?**
The site policy, `builtinBrowserDefaultDomainPolicy`, decides. Under `allow`, the default, the user is asked before each of Claude's actions on a flagged site. Under `block`, a flagged site listed in `builtinBrowserAllowedDomains` is usable without a question per action.

**What removes them for a private-network site?**
One of four exceptions: the user's **Allowed sites** list, **Allow for this session** in a thread of a project with a project chat, two cases in Code sessions on the device (**Allow for this session** and bypass permissions mode), or **Always allow** on the question in a Code session. Each has its own conditions, and setting `mcpPersistentAlwaysAllowEnabled` to `false` disables all four.

**What is Always allow for?**
It covers a name that looks public but leads only to private addresses, for example `staging.example.com`. It appears in Code sessions on the device in Claude Desktop 20.12914.0 or later and needs confirmation in a second window.

**What does it permit?**
Claude may read, click, and type on that site in Code sessions without asking. In **Auto mode**, it may run scripts there as well.

**Why might Always allow be missing?**
Where `mcpPersistentAlwaysAllowEnabled` or `autoModeEnabled` is `false`, it isn't offered and a previous choice no longer counts. It also might not be available to organizations managed from the Enterprise Admin Console.